**Custom skills in a Claude Enterprise domain claim**

Custom skills do not transfer when a personal Claude account migrates into a Claude Enterprise organization through a domain claim, the step that moves accounts on a company's email domain into its organization. This holds whether the member brings conversations and projects along or starts fresh. Members should export any skills they want to keep before migrating. The limit applies to personal-account migration; a whole-organization move from Team to Enterprise retains skills.